A build engineer named Kofi has written a quick check that runs whenever Claude Code is about to use a tool. It normally finishes in a second or two, and he would rather give it a short time limit than leave it with the standard one. He needs to know what the standard limit is and how to change it.

According to the hook-development skill in the plugin-dev plugin, command hooks, which execute bash commands, default to a 60-second timeout. Prompt hooks, which use LLM-driven decision making, default to 30 seconds. Each hook can set its own limit through the `timeout` field:

```json
{
  "type": "command",
  "command": "bash script.sh",
  "timeout": 10
}
```

Here Kofi's script gets 10 seconds in place of the 60 a command hook would otherwise receive.